**Worked example: planning requests for a 350-page annual report**

A developer on the first-party Claude API has a 350-page annual report stored locally. It is full of small-font tables and graphics, and analysts will ask Claude about it many times through the Messages API.

**Step 1: check the page limit.** One request may hold up to 600 pages, or only 100 if the request's context window is under 1M tokens. With a window of 1M tokens, 350 pages is within the cap. Below that size, the report has to be divided into at least four parts.

**Step 2: check the size limit.** The first-party Claude API allows 128 MB per request, and other platforms vary. The size and page limits both cover the full payload, so a second PDF sent in the same request would draw on the same allowances.

**Step 3: pick a source for the `document` content block.** A URL suits a PDF hosted online, which this one is not. Base64 data suits a local file. The report, however, is both large and reused, which points to a Files API upload referenced by `file_id`, and that keeps each request payload small.

**Step 4: plan for density.** Fitting under 600 pages is not enough for a document like this. Dense pages can exhaust the context window before the cap is reached, and a large PDF can fail even when it comes from the Files API. The developer splits the report into sections. Since PDF support relies on Claude's vision capabilities and treats each page as an image, downsampling the embedded graphics is a second remedy.